**`claude remote-control --continue` and `ListAgents` labels**

This Claude Code command resumes the most recent Remote Control session:

```
claude remote-control --continue
```

Claude Code 2.1.229 (August 12, 2026) documented it. That release also changed the `ListAgents` tool, which began marking disconnected Remote Control sessions as `offline` and labeling the user's cloud sessions as `cloud`.